Counting only newly stored activities would split one person's run of Security posture attestation changes whenever part of it arrives late from the Compliance API Activity Feed. The fix is to count across everything stored, using `created_at` so that the window follows how fast the person worked, not how fast you ingested. New storage then decides only whether to alert: a group qualifies if at least one of its activities was stored since the last run. Anthropic's sample burst rule works this way.